**Letting customers pay for Claude usage in an app**

A developer who wants customers to cover the Claude usage that an app generates can have each customer link their own Claude organization. The choice of payer is then made per request: every call to `/v1/chat/completions` or `/v1/messages` carries a `billing_policy` setting. The Claude Platform feature that provides this is Linked billing, available in beta since November 17, 2026 under the beta header `user-profiles-billing-2026-10-01`.